Suppose an application sends the same product photo to Claude in many separate requests and later switches to a different Claude model. On the Claude API, on Claude Platform on AWS, or on Claude Models on Google Cloud (Anthropic managed), the photo can be uploaded a single time and cited afterwards by ID in an `image` block, whichever current model handles the request. What makes this possible is the Files API used together with the Messages API, a combination available on all models on each of those three platforms.